Ashu Singhal, co-founder of the biotech R&D platform Benchling, put a figure on manual data work: "Up to 25% of scientists' time is spent on capturing and aggregating data." Anthropic's Benchling case study notes that researchers at universities and at biopharma companies alike still transcribe results by hand, aggregate data in spreadsheets and check analyses line by line.